Claude for Desktop is required to connect Claude to Messages and Apple Notes, so the first step is downloading it. The setup on a Mac then goes as follows:

1. Open Settings in the desktop app.
2. Search for "Extensions" and click it in the results.
3. Click "Browse extensions".
4. Install "Read and Send iMessages" and "Read and Write Apple Notes".